**OAuth discovery for Claude on serverless and edge platforms**

Some serverless and edge platforms route only the requests that fall under a path prefix, which leaves a remote MCP server unable to serve `/.well-known/*` at the root. A Claude connector hosted there can still complete OAuth discovery. The developer publishes the protected resource metadata JSON at some other HTTPS address, on the MCP server's origin or off it, and gives Claude that address in the `401` response. The most reliable route on such platforms is this one: the `resource_metadata` value in the `WWW-Authenticate` header.